Students using a homework-help site stare at a spinner until Claude's whole explanation is ready. The site's Rust backend calls the Claude API Rust SDK's `create()` method, and the developer wants the explanation to reach the page piece by piece.

The fix is a streaming request, which delivers the response as a series of events. In the Rust SDK, the streaming counterpart of `create()` is `create_stream()`, called on `client.messages()` with the request params:

```rust
let mut stream = client.messages().create_stream(params).accumulate().await?;
while let Some(event) = stream.try_next().await? {
    if let Some(text) = event.text_delta() {
        print!("{text}");
    }
}
```

The `accumulate()` step makes the stream also build the final message. The loop forwards each piece of text, here to standard output. One warning applies: the SDK doesn't retry a stream after it starts.